**Which model decides whether a mid-session system message is accepted**

In a Claude Managed Agents session that uses subagents, the primary model alone is tested for mid-conversation system message support. The beta API skips subagent models because the injected context goes to the primary thread and nowhere else. This describes the `system.message` event. When the primary model lacks support, the rejection is the `model_does_not_support_mid_conversation_system` validation error.